**Our adapter emits `"role": "tool"` for results. Will that work with Claude?**

*We route requests to several LLM vendors, and I'm adding the Claude API. I planned to reuse the same result message for all of them.*

It needs changing. Some other APIs set tool use apart with special roles such as `tool` or `function`, and the Claude API has no such separation. Output from a tool goes back in an ordinary `user` message, as a `tool_result` block in the content array:

```json
{
  "role": "user",
  "content": [
    {
      "type": "tool_result",
      "tool_use_id": "toolu_01A09q90qw90lq917835lq9",
      "content": "15 degrees"
    }
  ]
}
```

The `tool_use_id` matches the `id` of the `tool_use` block that asked for the call. Have your adapter put `tool_result` blocks first in that array, because text placed before them causes a 400 error.